The `cold-start-interview` skill in Anthropic's ai-governance-legal plugin (claude-for-legal repository) tells Claude to pause when a question needs more than a quick tap. For typed responses, Claude is to say "This one needs a typed answer — I'll wait" and hold the next question until the user replies. For uploads or shared documents, the user may paste the contents, share a file path or say "skip for now." A skipped item is flagged as a gap in the practice profile so it can be filled later.